The `market-researcher` managed-agent template in Anthropic's anthropics/financial-services repository treats third-party reports and issuer materials as untrusted. It uses three-tier isolation to handle them. The first tier is the `sector-reader` worker, the second tier consists of the `comps-spreader` worker together with the orchestrator, and the third tier is the `note-writer` worker. Each tier has its own defined set of tools and connectors.